**Checking external keys from a shell with an API key**

With an API key stored in `$ANTHROPIC_API_KEY`, one shell command retrieves an organization's external key configs from `api.anthropic.com`. The key travels as a bearer token, and double quotes around that header let the shell expand the variable.

```bash
curl https://api.anthropic.com/v1/organizations/external_keys \
    -H 'anthropic-version: 2026-10-21' \
    -H "Authorization: Bearer $ANTHROPIC_API_KEY"
```

This command targets the Claude API operation `GET /v1/organizations/external_keys`, whose name is List External Keys.